Specific failures first, general status errors next, network problems last: that is the order of `except` clauses around a Claude API call in the Anthropic Python SDK. Typed exceptions like `RateLimitError` and `BadRequestError` lead. The middle clause tests for a status code of at least 500, which means a server error worth retrying later, and otherwise reads `e.message`. That clause catches `anthropic.APIStatusError`, and the last one catches `anthropic.APIConnectionError`.

```python
try:
    response = client.messages.create(...)
except anthropic.RateLimitError:
    outcome = "rate limited"
except anthropic.BadRequestError as e:
    outcome = e.message
except anthropic.APIStatusError as e:
    outcome = "retry later" if e.status_code >= 500 else e.message
except anthropic.APIConnectionError:
    outcome = "network error"
```